The founder of a museum audio-guide company wants a part-time bookkeeper, currently an organization user on Claude Platform, to hold a billing-type role in just the area that runs script generation. She can't find a way to assign it.

Within a workspace, a section of an organization with its own members and keys, organization users and developers can be given one of four roles:

- Workspace Admin
- Workspace Developer
- Workspace Limited Developer
- Workspace User

Workspace Billing is absent from that list because it cannot be assigned manually. A member inherits it by holding the organization `billing` role. The founder can pick one of the four assignable roles, or give the bookkeeper the organization `billing` role, which brings automatic access to all workspaces. Roles work differently on Claude Models on Google Cloud (Anthropic managed) and Claude Platform on AWS.